The per-user configuration is what Claude Desktop downloads from Claude for Government for a signed-in user. It covers product availability; tools, connectors, and plugins; network and folder limits; a banner message; and telemetry, update, and restart settings. Administrators manage all of these in the Claude for Government portal. The list of models a user can pick comes from that user's seat tier.